**Using a gcloud token to request Claude usage data**

The command `gcloud auth application-default print-access-token` prints a Google access token. Placed after `Bearer` in the `Authorization` header, that token fills the spot that `$ANTHROPIC_API_KEY` occupies in a request to `api.anthropic.com`:

```bash
-H "Authorization: Bearer $(gcloud auth application-default print-access-token)"
```

The version header does not change and remains `anthropic-version: 2026-10-21`. This is how a curl request authenticates to Get Messages Usage Report on Google Cloud (Anthropic managed), whose host is `claude.googleapis.com`. That endpoint is part of the legacy Usage and Cost API, with `GET /v1/organizations/analytics/usage` recommended for new integrations.